A museum's digital team runs everything in a Google Cloud project. Sam, their backend developer, has a working curl command from a previous job that called Anthropic directly, and he needs the equivalent for listing what the exhibit guide agent has saved.

On Google Cloud (Anthropic managed), the beta List Memories endpoint lists the memories, meaning text documents, in a memory store. The host is `claude.googleapis.com`, and the URL carries the project and workspace ID ahead of `/invoke/v1/memory_stores/...`:

```bash
curl https://claude.googleapis.com/v1/projects/$ANTHROPIC_GOOGLE_CLOUD_PROJECT/locations/global/workspaces/$ANTHROPIC_GOOGLE_CLOUD_WORKSPACE_ID/invoke/v1/memory_stores/$MEMORY_STORE_ID/memories \
    -H 'anthropic-version: 2026-10-21' \
    -H 'anthropic-beta: agent-memory-2026-07-22' \
    -H "Authorization: Bearer $(gcloud auth application-default print-access-token)"
```

The location segment is `global`. Sam's bearer token is the output of `gcloud auth application-default print-access-token`, and the version and beta headers are `2026-10-21` and `agent-memory-2026-07-22`.